Configuration merging in an `mcp_toolset` determines the final settings of each remote Model Context Protocol tool in the Claude Messages API's MCP connector (beta). Precedence runs from tool-specific `configs` (highest), to the set-level `default_config`, to system defaults (lowest), and each field resolves separately.

```json
{
  "type": "mcp_toolset",
  "mcp_server_name": "google-calendar-mcp",
  "default_config": {"defer_loading": true},
  "configs": {"search_events": {"enabled": false}}
}
```

Here `search_events` ends up with `enabled: false` from `configs` and `defer_loading: true` from `default_config`. Every other tool gets `enabled: true` from the system default along with `defer_loading: true` from `default_config`.